A plant supervisor at Bristol Myers Squibb (BMS) hears that the company's programmers got an AI tool first. He asks whether people outside software work were meant to be included too.

They were. Anthropic's case study "Speeding up new medicine discovery" lists 30,000+ employees, all of them, as having Claude access. The rollout happened in stages. BMS first gave Claude Code to its global developers and data scientists, more than 3,000 people. As Claude Code was adopted, BMS expanded the rollout, and at the time of the case study it planned to bring Claude Cowork to all 30,000+ employees. The case study describes the Claude Cowork step as a plan, so the supervisor should read it as intended rather than completed.